Ines maintains an internal agent framework, and her team asks whether the proposal for sharing workflow instruction folders over the Model Context Protocol (MCP) was ever backed by working code or existed only on paper. The proposal is SEP-2640, the Skills Extension, created on 2026-04-23 and now at Final status. It sits on the Extensions Track, and that track carries a rule from SEP-2133: an Extensions Track SEP must have at least one reference implementation in an official SDK before it is reviewed. Ines can therefore tell her team that SDK code was a precondition of review, and SEP-2640 lists implementations for the Python, C# and Go SDKs. One caution applies to her report. A Final SEP is a historical record of the design as accepted, so she should take authoritative requirements from the current MCP specification and its changelog.